**This is my first time automating messages into Zoom Team Chat on a timer, and I'd like to avoid the obvious mistakes. Is there anything in particular I should watch for?**

Two pitfalls are called out in the scheduled alerts example of the Zoom plugin's team-chat skill, which is part of a partner-built Claude plugin in Anthropic's knowledge-work-plugins GitHub repository. The first concerns credentials: "Don’t store tokens in plaintext." A scheduled alert handles either a user token (Team Chat API) or a bot token (Chatbot API), and the warning is stated for tokens generally.

The second concerns the cron job, the scheduled task that sends the alert. The skill says to make it idempotent, meaning that a repeated run has the same effect as a single run. The stated reason is to avoid duplicate messages.